Podcast hosts on a hosting service each get a generated show page, and too many of those pages came out cream-colored. The developer added "don't use cream" to the Claude Opus 4.8 prompt, then "make it clean and minimal." The cream went away, but now the pages share a new set of colors.

This is a known pitfall with Claude Opus 4.8. Generic design instructions of this kind tend to move the model from its default palette to another fixed palette, and they do not produce variety. What works reliably is an explicit spec, since Claude Opus 4.8 follows such specs precisely. The developer can collect each host's choices and write them into the prompt as hex colors, a typeface style, a corner radius and a section order. For hosts with no preferences, the other reliable route is having the model propose options before building.